Store Manager for Horoshop by MakeBox, a Claude marketplace plugin for Horoshop (Хорошоп) online stores, covers several areas of store work according to its listing. On the order side it handles orders, statuses, payments and tracking numbers (ТТН). On the product side it handles products, prices, discounts, sales and stock. It also offers price list import, sales reports, catalog audit, and product descriptions with SEO written in Ukrainian and Russian.